**The `cloudflared` service in the MCP Tunnels Compose file**

`cloudflared` runs Cloudflare's tunnel agent in the reference `docker-compose.yaml` for MCP Tunnels (private beta). It takes the tunnel token through `TUNNEL_TOKEN` and reads a config file mounted read-only. The image digest can be verified at https://hub.docker.com/r/cloudflare/cloudflared/tags. This excerpt leaves out the hardening and logging options:

```yaml
cloudflared:
  image: cloudflare/cloudflared@sha256:6b599ca3e974349ead3286d178da61d291961182ec3fe9c505e1dd02c8ac31b0
  command: tunnel --no-autoupdate --config /etc/cloudflared/config.yaml run
  environment:
    - TUNNEL_TOKEN
  volumes:
    - ./config/cloudflared-config.yaml:/etc/cloudflared/config.yaml:ro
```